The `order` parameter on the Compliance API's remote session messages endpoint (Claude Enterprise only) sets the direction of a cloud session transcript. Without it, the oldest message comes first, and `order=desc` puts the newest first. In either direction, retain the sequence as delivered. Each message's `created_at` is a commit timestamp, which consecutive messages can share or have slightly inverted, so it is a poor sort key.

```bash
curl --fail-with-body -sS -G \
  "https://api.anthropic.com/v1/compliance/apps/sessions/remote/cse_01WpQrStUvXyZaBcDeFgHjK6/messages" \
  -H "x-api-key: $ANTHROPIC_COMPLIANCE_ACCESS_KEY" \
  -H "anthropic-version: 2026-10-21" \
  --data-urlencode "order=desc"
```